A value like `claude_proj_abc123` is a Claude project ID as the list endpoint hands it back. When asking the Claude Compliance API for a project's collaborators, that ID goes into the URL path, between `projects/` and `/collaborators`. The List project collaborators endpoint calls this string path parameter `project_id`, as its route shows: `GET /v1/compliance/apps/projects/{project_id}/collaborators`.